**Forwarding rules for `gap`, `terminated` and `verification`**

The `gap` and `terminated` envelopes are control messages that a webhook endpoint MUST pass on to the consuming client, using the same channel through which it forwards events. This rule belongs to the Model Context Protocol Events extension (SEP-3415, created 2026-10-05, Final). The third envelope type, `verification`, is handled differently: the endpoint consumes it, replies in the HTTP response, and does not forward it. The client finds out how verification went from the result of its `events/subscribe` request, the call that registers the callback URL.